# Troubleshooting: a Claude Enterprise rollout that started with spend caps

**Symptom.** An admin began planning a Claude Enterprise rollout by deciding where spend caps should sit. No groups have been defined yet, and the plan cannot say what each cap applies to.

**Cause.** The decisions were taken out of order. A rollout answers five of them, in this sequence: Structure & Identity, Access, Governance, Spend, Visibility. Each one scopes those that follow, and Spend is fourth. Caps attach to groups, so a cap has nothing to attach to until the groups are settled.

**Fix.**

1. Return to Structure & Identity. Decide how many organizations the company runs and which groups live inside them. All other controls scope to these groups.
2. Work through Access and Governance next.
3. Take up Spend again with two questions: where the caps sit, and who owns the escalation.
4. Expect to revisit the numbers. Caps get tuned once usage appears.

**Caution.** Do not invent throwaway groups just to unblock the caps with the intention of reorganizing them later. Group structure is hard to undo, because most Claude Enterprise controls attach to groups. An IdP-group-to-role mapping ties a group in the company's identity provider (IdP) to a role, and changing one that is live shifts access for every member it covers. Adjusting a cap after usage appears is an expected part of the rollout, while a remapped group changes what its members can reach.